**Naming another party's product in a playground entry**

Whenever an entry in Anthropic DevRel's claude-code-playground repository names a third-party product, service or mark, its README carries a line for that item: "[Product] is a trademark of [Owner]; use here is descriptive and implies no endorsement." Each item gets a separate line, and an entry that names no such item says "None" instead. The entry template, `_template/README.md`, collects these lines under "Third-party notices", its last headed section.